**Q: I've looked at the BWG Global Research plugin for Claude, and I assumed it only has a tool for signing up to events, with nothing for backing out or following the calendar. Have I got that wrong?**

You have. The BWG Global Research plugin lists three event tools: `bwg_register_event`, `bwg_cancel_event_registration` and `bwg_my_registered_events`. Cancellation therefore has its own named tool next to registration. Two further tools concern the schedule: `bwg_forward_schedule` and `bwg_forward_schedule_changes`. These five match BWG's description of the plugin, which says users can access its upcoming research schedule and get added to upcoming forums, based on their subscription entitlements.